`inference.gateway.model_map`, `inference.credentials.exchange.params`, and `inference.credentials.exchange.headers` are the model gateway settings of a self-hosted Claude Managed Agents server that exist only in the YAML settings file. None has an environment variable. `model_map` applies with `inference.provider: gateway`. The other two apply with the `oauth_exchange` supplier: `params` holds up to 16 extra request parameters, and `headers` holds extra headers for the token endpoint. Quote all values in `model_map` and `headers`, as for `inference.headers`.

```yaml
inference:
  credentials:
    exchange:
      headers:
        X-Tenant: "0042"
```